A marketing tool drafts campaign copy with an agent, and some runs end with little output. The developer's workaround scans the reply text for apologetic phrases to guess whether the request was refused. Claude Managed Agents reports this directly. In the Rust SDK's beta event stream, the `SessionStatusIdle` event has an optional `stop_details` field that describes an early stop such as a refusal, and `details.kind()` names the kind.

Because the field is optional, read it with `if let Some`. It is separate from `stop_reason`, which still decides whether the loop exits:

```rust
// Event = BetaManagedAgentsStreamSessionEvents
Event::SessionStatusIdle(idle) => {
    if let Some(details) = &idle.stop_details {
        eprintln!("Stopped early: {}", details.kind()); // such as a refusal
    }
    if idle.stop_reason.kind() != "requires_action" {
        println!("Stopped: {}", idle.stop_reason.kind());
        break;
    }
}
```

Checking `stop_details` before the `break` means the early-stop kind gets logged even when this event ends the loop.